**Q: I want people with their own Zoom accounts to connect them to my app. Which flow handles that, and what do I need to set up?**

That is User Authorization OAuth, with grant type `authorization_code`. The Zoom plugin, a partner-built Claude plugin in anthropics/knowledge-work-plugins, describes it in its OAuth guide as the flow for SaaS apps built for other Zoom users, where users authorize your app to act on their behalf and you need per-user access control.

Three credentials are required: a Client ID, a Client Secret and a Redirect URI, which is the address Zoom sends the user back to after authorization. The Redirect URI must match the one in your marketplace app configuration.